**Enrollment URLs in the User Profiles API (beta)**

A user profile in Anthropic's beta User Profiles API stands for an entity, such as an end customer, and is identified by an ID of the form `uprof_...`. An enrollment URL is a link given to that entity so that it can enroll in a program. On Claude Platform on AWS, the link sends the profile's end customer to the Verification Portal.

The operation that produces the link is Create Enrollment URL:

```
POST /v1/user_profiles/{user_profile_id}/enrollment_url
```

Its single path parameter, `user_profile_id`, is a string. It holds the `uprof_...` ID of the profile that the link is created for, so the path alone determines whose link comes back.

The platform matters. Create Enrollment URL is how the Verification Portal link is made from Claude Platform on AWS. An integration on the Claude API creates an action URL instead.

A successful call returns a `BetaUserProfileEnrollmentURL` object, which has three fields:

| Field | Type | Meaning |
|---|---|---|
| `type` | `"enrollment_url"` | The object type, which never takes another value |
| `url` | string | The enrollment URL to send to the end user |
| `expires_at` | string (date-time) | The moment at which the URL expires |

Of the three, `url` is the part that reaches the end user. The `type` field identifies the object, and `expires_at` tells the calling application how long the link remains valid.